Finding out which social accounts are connected, building a campaign that spans several platforms and checking how posts are performing are three jobs that a Claude Code user can do through command-line interface (CLI) commands. A suite of commands for account discovery, multi-platform campaign creation and post performance monitoring comes with Postiz, Nevo David's social media automation plugin in the claude.com plugin marketplace.